Entries in `input_transformations`, the Claude Messages API's report on replayed thinking blocks (beta header `thinking-binding-controls-2026-08-01`), will gain new `type` and `reason` values as later checks arrive. Code that reads the field should pass over anything it doesn't recognize. The replay script `drop_block_probe.py` prints `WARN` for a reason outside the three known ones. A Python filter over the parsed response body:

```python
TYPES = {"thinking_dropped", "thinking_mismatch_allowed"}
REASONS = {"prefix_binding_mismatch", "model_binding_mismatch", "organization_binding_mismatch"}

known = [e for e in body.get("input_transformations", [])
         if e.get("type") in TYPES and e.get("reason") in REASONS]
```